**Counting how many batch requests succeeded or failed**

After a Message Batch in the Claude API has finished, a developer can see how many of its requests succeeded, errored, were canceled or expired. Those numbers do not work as a live progress meter: until the whole batch ends, each request stays counted as `processing`, and only then does it shift to `succeeded`, `errored`, `canceled` or `expired`. Summing the five keys gives the batch's total request count at any time. The object that holds this tally is `request_counts`, part of the Message Batch object returned by `POST /v1/messages/batches`.